Instead of requesting tools one round at a time and reading each result, a Claude model can put the whole sequence of calls into a single script. That script runs in a code execution container and makes the calls with no model sampling in between. Afterward the model sees the script's printed output and nothing else from those calls. This removes repeated waits for a first token and keeps large intermediate results away from the model, in return for some fixed startup time. On the Claude API the feature is called programmatic tool calling.